**Who has checked this early-stage design?**

Kwame, a security engineer, is asked to sign off on a prototype that uses a young Model Context Protocol (MCP) extension. The developer assumes that the project's most senior reviewers have read every change to it.

That assumption is unsafe, and SEP-3392, "Extension Lifecycle" (created 2026-09-25, Final), names the risk itself. Extensions at the Experimental and Beta stages iterate with Extension Maintainer approval only, without Core Maintainer review. An insecure design can therefore be implemented before anyone with security expertise has read it.

Kwame first establishes the extension's stage; the extensions page lists each extension with its stage. He then weighs the controls that SEP-3392 lists: extensions are disabled by default, Beta and Stable entry each require a SEP, a Core Maintainer approves entry into those directories, Stable changes wait for a core protocol revision, and Core Maintainers can archive an extension.